A code-review bot runs on Claude Sonnet 5.6 and sometimes hands a pull request discussion to a different model, then takes it back. The developer needs to know which handoff keeps the analysis done so far.

Claude Sonnet 5.6 stores its reasoning in thinking blocks, and Claude Opus 5.6 is the only other model that this reasoning carries over to. Escalating a hard review to Claude Opus 5.6 preserves it. Rolling back to Claude Sonnet 5.5, or moving to any other model, doesn't: the API drops the blocks that the target can't read and doesn't charge for them.

The loss isn't permanent. If the discussion later returns to Claude Sonnet 5.6, the model reads its own blocks again. For that to work, the bot keeps sending the full history, thinking blocks included, throughout the switches.